A team that wants to fold specialist subagents into one main agent loop, scoring each change on the same eval before and after, can work from a repository that bundles a Claude Code skill (in the `skill/` directory), four scripts, a reference loop and an example that can be run. A map of these pieces is in the repository's `README.md`. That bundle is Anthropic's single agent loop kit, published on GitHub as anthropics/single-agent-loop-kit and labeled an unmaintained reference implementation.